Prompt-based hooks and agent-based hooks are two kinds of hook that Claude Code offers in addition to shell command hooks. Both use a Claude model to evaluate conditions. They are meant for decisions that require judgment, whereas a shell command hook, which Claude Code runs at a specific point in its lifecycle, suits deterministic rules.